**Can a PHP app talk to Claude Platform on AWS? I can't tell what to require with Composer.**

PHP is supported on Claude Platform on AWS, the Anthropic-operated way to reach Claude through AWS infrastructure. Require the Anthropic SDK and the AWS SDK together:

```bash
composer require anthropic-ai/sdk aws/aws-sdk-php
```

The client class is `Anthropic\Aws\Client`. It needs an AWS region and your Claude workspace ID, which you can supply as named arguments:

```php
$client = new Anthropic\Aws\Client(awsRegion: '...', workspaceId: '...');
```

If `AWS_REGION` and `ANTHROPIC_AWS_WORKSPACE_ID` are set in the environment, the arguments can be left out:

```php
$client = new Anthropic\Aws\Client();
```

Neither value has a default fallback, so choose one of the two ways for each.